Users who added a Claude Code marketplace through a link like `https://example.com/marketplace.json` hit different errors on relative-path plugins depending on whether they have the plugin yet. Because the relative directory was never fetched, a new install stops with `its marketplace entry path does not stay inside the marketplace directory`. For someone who installed the plugin earlier, loading fails instead, and the message is `Plugin source path refused`.